Before large refactors, Ingrid has Claude Code draw up a plan, then pastes the text into a file in the project by hand so that it sits next to the code. Her teammates each do something different. One setting removes the copying: `plansDirectory` tells Claude Code where plan files go, and a path within the project keeps them inside the repository.

```json
{
  "plansDirectory": "./plans"
}
```

The key belongs in the team's shared settings file, `.claude/settings.json`, saved at the top of the repository. Once Ingrid commits it, everyone who clones the project gets the same location for plans. If the file already holds other keys, such as `permissions` or `hooks`, `plansDirectory` sits beside them at the top level. The file has to stay comment-free JSON, because Claude Code doesn't accept comments in a settings file.